Parallel-safe marking is something a harness, the developer's code that handles Claude's tool calls, can apply to dedicated read-only tools such as `glob` and `grep` in a Claude API agent. The same searches lose this option when they run through bash. All bash calls arrive as command strings, so the harness can't separate a parallel-safe `grep` from a parallel-unsafe `git push`, and it must serialize them, running one after another.